`locationMetadataEnabled`, a boolean managed-configuration key in Claude Desktop on 3P, determines whether Claude is told the user's time zone. With the key off, Claude doesn't get the time zone, and the effect depends on where the work happens. In a chat, the commands that Claude runs go by UTC. A task or Code session on the user's computer is different: it still goes by that computer's clock.